**Worked example: a failing Zoom webhook**

Suppose a developer has built a Zoom integration and reports only that the webhooks are broken. The developer has installed the Zoom plugin, a partner-built Claude plugin in the GitHub repository anthropics/knowledge-work-plugins that helps plan, build and debug Zoom integrations. The case fits its debug-zoom-integration skill, whose job is fast debugging of something that already exists and is failing.

**Collecting evidence.** The report is too thin to work from, and the skill directs Claude to request five kinds of evidence. Put as questions to this developer, they are:

- What is the exact error text?
- Which platform and SDK/runtime are involved?
- Is there a relevant request or payload sample?
- What worked, and what failed?
- Is the issue reproducible or intermittent?

**Working through the layers.** The skill prescribes an order of five steps. Auth and app configuration is step 1, so it is considered ahead of the webhook event itself. Request construction or event verification follows as step 2. The remaining steps are SDK initialization or platform mismatch (3), media/session behavior (4), and MCP (Model Context Protocol) transport and capability assumptions (5).

**Choosing a reference.** The skill lists seven Zoom reference areas for routing: `oauth`, `rest-api`, `webhooks`, `meeting-sdk`, `video-sdk`, `rtms` and `zoom-mcp`. For this developer, `webhooks` matches the reported symptom by name, while `oauth` would be the candidate if the evidence pointed to an auth problem.